**`disableWorkflows` in Claude Code managed settings**

`disableWorkflows` is the key that keeps Claude Code dynamic workflows off, including in sessions where `ANTHROPIC_BASE_URL` points at an LLM gateway. An admin sets it to `true` in a managed settings file or MDM policy:

```json
{
  "disableWorkflows": true
}
```

The key is needed because turning workflows off on the Claude Code admin settings page doesn't cover gateway sessions. With several managed settings sources, set it in each one.